**Where a pending correction appears in Claude for Manufacturing**

Some corrections suggested by a Claude for Manufacturing skill wait for the user's approval before anything changes. The plugin's house style puts such a pending fix in two places: in the conversation and on the artifact page itself, so someone reading only the page still sees that a decision is outstanding. The component that carries it on the page is called the proposal block, and `shared/artifact-style.md` describes it as being "for anything awaiting a yes."